A vendor manager at a contract research organization keeps a file on each supplier. While colleagues evaluate Claude Science, he wants to record which outside companies handle data on Anthropic's behalf, and he would like a reference that does not go stale.

Those companies are called subprocessors, and Anthropic publishes a current list of them at trust.anthropic.com. Anthropic's FAQ for CIOs and IT leaders in the Claude Science product guide points to that address when asked who the subprocessors are.

The list is updated as it changes. A copy pasted into his supplier file would show only the day he took it, so he records the address trust.anthropic.com and checks the page again whenever he needs the current names.